Translating community feedback, tagging it, and grading it are three jobs that Claude now helps with at one global humanitarian organization, according to a Claude for Nonprofits case study. The feedback comes in through the organization's Community Accountability Reporting Mechanism, known as CARM. That organization has more than 200 programs in 30+ countries, is classed as large, and has North America as its listed location: it is Prosper Global.